Update Session, the beta Managed Agents operation `POST /v1/sessions/{session_id}`, changes settings such as the title on an existing session. It is callable in three places shown here: directly at `api.anthropic.com`, on Claude Platform on AWS, and on Google Cloud (Anthropic managed). The curl calls for these platforms differ in base URL, in authentication and in how the workspace is given. AWS uses SigV4 signing and an `anthropic-workspace-id` header, Google Cloud uses a `gcloud` access token with the workspace ID in the URL path, and the direct call sends an Anthropic API key as a Bearer token.